**How do I import our hosted agents and session history into a self-hosted server?**

*We have dozens of agents, skills, and old sessions on hosted Claude Managed Agents. What's the export and import path?*

No import path exists. A self-hosted Claude Managed Agents server has its own database, which starts empty, and it can't import resources or past sessions from the hosted service.

For resources, the migration is to create them again on your server. That covers your agents, skills, vault credentials, and memory stores. Afterward, update the IDs in your client so that it refers to the resources on your server and not to the hosted ones. Past sessions can't be brought across, so don't plan on seeing that history on the new server.